**Getting Claude for Government usage figures into your own tools**

An organization owner who wants token counts and estimated cost in an internal tool, and not only on the Analytics page, can fetch them over HTTP. Claude for Government serves those figures per day, per hour, per member, per product, or per model, metered exactly as the Analytics page meters them. The interface only reads data and changes nothing. It is called the Analytics API, and it is in beta.